**Q: Our slowest Claude API tasks are the big ones with lots to write. Firing a duplicate request at a deadline and taking the first finisher should fix that tail, right?**

Unlikely. That technique, a hedged request, is expected to help mainly where slow tasks come from sampling variance or stalls. In those cases a fresh attempt has a chance of finishing quickly. Where tasks are slow because they are long, the second attempt is long too, and it starts later, so you pay for another attempt with little to gain.

Work out why your slow tasks are slow before choosing a fix. When replies run long, token limits match the problem better: a task budget the model can see across the loop, with `max_tokens` as the per-response backstop.